Ctrl + R in Claude Code starts a reverse search through your prompt history, the prompts you have already sent. It lets you look up an earlier prompt by searching for it, whereas the ↑ and ↓ arrow keys scroll through that history. Since keyboard shortcuts vary slightly from one terminal or IDE to another, press `?` while in a session to see exactly what is available in your environment.